`--server-card` in the MCP Inspector CLI has three outcomes for a Server Card (the JSON description of a remote MCP server) that can't be obtained. If neither the URL nor its `/server-card` location has a card, the run exits `1` with code `usage` and lists the URLs it tried. A network error, a server error, or no answer within `--connect-timeout` exits `4` with `server_card_unavailable`. An address the destination guard refuses exits `12` with `fetch_refused`.